**Didn't new Cowork projects use to start in my Documents folder? The picker opens somewhere else now and I'm not sure whether I changed something.**

You probably didn't; the default moved. Claude Desktop v1.11187.4, released 2026-06-05, updated the folder picker for Cowork's New project action. Before that release it defaulted to `~/Documents`. Afterward it defaulted to your Claude data folder, at this path:

```
~/Claude/Projects
```

The `~` stands for your home folder. What changed was the picker's default location when you create a new Cowork project, so if you accepted the default on v1.11187.4 or later, look for the project under `~/Claude/Projects` rather than in Documents.